A dairy cooperative's developer has half-written a ticket asking the network team to open an inbound path to the on-premise Kubernetes API server, so that a milk-pickup scheduling assistant can authenticate to the Claude API.

The ticket is unnecessary if the federation issuer, the record of the cluster in Workload Identity Federation (WIF), uses `inline` keys. In that mode Anthropic never attempts to reach `issuer_url`; it only compares the value with the `iss` claim of the pod's token.

The issuer has three fields, `name`, `issuer_url` and `jwks`:

```json
{
  "name": "onprem-k8s",
  "issuer_url": "https://kubernetes.default.svc.cluster.local",
  "jwks": {
    "type": "inline",
    "keys": [{ "kty": "RSA", "kid": "...", "n": "...", "e": "AQAB" }]
  }
}
```

The keys come from `kubectl get --raw /openid/v1/jwks`, and the developer must update them whenever the cluster rotates its service account signing key.